A reviewer of the Anthropic SDK for Python who notices absent client-side validation, an unchecked API response, or no runtime type check on input already covered by the caller's types should normally stay silent, without proposing a check for robustness or idiom's sake. Speaking up is right only when the value decides a security or permission question, or when reading into a possibly non-object error body would otherwise throw (the fields read still pass through as-is). Things an application can do to its own process, credentials or telemetry are likewise left out, per REVIEW.md in anthropics/anthropic-sdk-python.